`InputRequiredResult` is the response that a Model Context Protocol (MCP) server gives to a `tools/call` needing third-party authorization, in the non-normative example from the 2026-07-28 specification. It contains a `requestState` and an `elicitation/create` request with `mode: "url"` and `url: "https://mcp.example.com/connect?..."`. The `requestState` encodes information about the original request and the user. Once the user finishes authorizing and retries, the client sends `tools/call` again with the `ElicitResults` and the `requestState`. The server then retrieves the token bound to the user's identity and calls the third-party API.